On a youth soccer league's flat registration form, a "Yes" sits beside a small square. Coach Dmitri wants the square ticked, but his first attempt put the mark across the word itself.

FORMS.md for the PDF skill in the research-agent demo of `anthropics/claude-agent-sdk-demos` addresses checkboxes on forms without fillable fields. In `fields.json`, the `entry_bounding_box`, where the mark is placed, must target the small checkbox square and not the label text. The `label_bounding_box` covers the label, such as "Yes". Setting the `entry_text` text to "X" checks the box.

```
{
  "page_number": 2,
  "description": "Checkbox that should be checked if the user is over 18",
  "entry_bounding_box": [140, 525, 155, 540],
  "field_label": "Yes",
  "label_bounding_box": [100, 525, 132, 540],
  "entry_text": {
    "text": "X",
  }
}
```

Dmitri's fix is to move the entry box off the word and onto the square.